A maintenance lead at a stamping plant has a press down with an error number on its panel. She knows the maker's PDF is somewhere on the shared drive, but nobody ever opens it while a line is stopped. Anthropic's Claude for Manufacturing plugin addresses this in its breakdown-diagnosis skill, whose evidence-sources reference lists five sources in order of value and places the manufacturer's manual fifth, after close-out notes, the sensor window, maintenance history and photos. The reference describes the manual as a PDF in a document library "containing exactly what is needed and never opened during a breakdown." What it holds is specific: troubleshooting trees keyed to fault codes, tolerances, and specified procedures. The reference's reasoning is that a technician at a stopped machine has all five sources available and time to assemble none of them, so the skill brings the manual in alongside the other four.